**Why each request goes back to the original Claude model**

If every call begins at the model you asked for, even after a fallback model handled the previous one, the beta client-side refusal fallback middleware has been given nothing to remember the handover with. All Claude SDKs with the middleware flag this with a single logged warning, apart from Go. The missing piece is a `BetaFallbackState`, passed in Go with `betafallback.WithBetaFallbackState(state)`.